After a trade show, a marketing coordinator is left with a list of names and company names but few ways to reach anyone. Her manager wants working email addresses, phone numbers and some background on each company before the sales team begins calling.

Filling in such gaps is called enrichment, and the ZoomInfo connector for Claude offers it. ZoomInfo's Claude marketplace listing says that the connector enriches contacts and companies with 300+ data points. Those include verified work emails, direct dials, firmographics (descriptive facts about a company), technographics (the technology a company uses) and org structure. The listing also says that the connector supports lead generation and building targeted prospect and account lists, so she could extend her list as well as complete it. The enrichment tools include `enrich_contact` and `enrich_company`.